**Does voice mode go through our AI security server like typed chat does?**

Largely, with two differences. Inference hooks, the Claude Enterprise feature that asks your AI security server to allow or deny governed requests, send voice mode prompts and tool calls to your endpoint. A small share of tool calls isn't sent, though, so don't treat Inference hooks as your sole control for voice.

The second difference is what the user experiences on a denial. In voice mode, the call usually ends with a general error message, and the deny reason that your server supplied isn't displayed.